**When checking the administrator's NAV, is it the AI agents that do the reconciliation math?**

Not in the setup that Anthropic's guide "The AI investment firm" describes. There, code does the reconciling: it compares positions, prices, accruals, and fees against the fund administrator's net asset value (NAV). The agents have a different job. For each break, meaning a place where the figures fail to reconcile, they propose a root cause. The guide lists this shadow NAV calculation, checked against the administrator's, as one of two good places to start in fund finance, along with the month-end close.